Adding agents or supervisors to a Zoom Contact Center team takes a different OAuth permission than removing them. In the granular scopes reference of the Zoom plugin for Claude (anthropics/knowledge-work-plugins), assigning people shares a scope with creating a team, `contact_center:write:team:admin`, while unassigning them shares one with deleting a team, `contact_center:delete:team:admin`. Editing a team or moving it falls under a third scope, `contact_center:update:team:admin`.